**Q: I'm a regular member of our company's Zoom account. Only the owner or an admin can build a Team Chat integration, right?**

There is a third option. The prerequisites in the Zoom plugin's `build-zoom-team-chat-app` skill are a Zoom account plus one of three things: being the account owner, being an admin, or having the "Zoom for developers" role enabled. Someone who is neither owner nor admin can therefore qualify through that role. It is switched on under User Management → Roles → Role Settings → Advanced features, where "Zoom for developers" is enabled.